Copying last quarter's settings file saved time for an engineer at a translation agency, but the copy came from a different project. He updated the ID and isn't sure that he updated the address. The file is `.env` for a Claude Enterprise MCP tunnel on Docker Compose:

```bash
TUNNEL_ID=tnl_01...
TUNNEL_DOMAIN=abc123.tunnel.anthropic.com
```

Running the stack's setup component won't settle the doubt, because it can't detect a wrong domain. The check is manual: he asks an Owner (Owner or Primary Owner) to compare both values with the **Tunnel ID** and **Domain** on the tunnel's page in claude.ai. In a Helm install, the Owner compares the values in `values.yaml` instead.

Unchanged values are correct in one case. When the deployment is another install of an existing tunnel, it uses the same tunnel ID and domain as that tunnel.